Anthropic supplies default encryption for Claude, so no organization is required to bring a key of its own. Eligible organizations on Enterprise plans or the Claude Platform that prefer their own key can opt to swap that default for one they provision and control, used on certain data such as chats, projects, and files. The opt-in alternative is called a customer-managed encryption key, or CMEK.